Saving `install.cmd` or an apt signing key for Claude Code needs a folder the user can write to. Downloading to such a folder resolves `curl: (23) Failure writing output to destination` and `curl: (23) client returned ERROR on write` at that step. Piping the installer into bash is a separate case:

```bash
curl -fsSL https://claude.ai/install.sh | bash
```

Check connectivity or use an alternative installer if a command like this yields `curl: (23)`, or if the install shows `curl: (56) Failure writing output to destination`.